A spreadsheet of everyone in the company's Claude organization turns up in a shared folder, and the office IT lead wants to confirm whether it came from a download of the roster. He assumes the logs show only changes, not people looking things up.

Anthropic's Compliance API logs read and export access to membership data as well. In `GET /v1/compliance/activities`, `org_members_exported` records the members list being exported as CSV. `org_user_viewed` and `org_users_listed` record an organization user being viewed and users being listed, while `org_invite_viewed` and `org_invites_listed` do the same for invites. He starts with the export type and widens the filter to the other four if needed:

```http
GET /v1/compliance/activities?activity_types[]=org_members_exported
```

Since a page may contain fewer than `limit` entries while `has_more` is `true`, he pages to the end.